At its launch on April 16, 2026, Claude Opus 4.7 was Anthropic's most capable model for complex reasoning and agentic coding. Its pricing matched Claude Opus 4.6 at $5 / $25 USD per MTok (million tokens). Two differences matter when moving from Opus 4.6: Claude Opus 4.7 has an updated tokenizer, and it includes API breaking changes. Developers should read the migration guides before upgrading.